**Q: Odd bug in my Zoom Video SDK for Web app. If I join late, people who already have cameras on never appear, though anyone who starts video afterwards shows up fine. My guess is that no event fires for the ones already on camera. Is that it?**

Your guess is correct. The video-rendering guide in the Zoom plugin for Claude warns that when you join a session where participants already have video on, you won't receive `peer-video-state-change` events for them. An app that renders remote video only from that event's handler therefore misses those people. You must render their videos manually. The guide does this after joining and starting your own video: it goes through `client.getAllUser()` and calls `stream.attachVideo()` for every other participant whose `bVideoOn` is true.